# Timeline: Schedule Timestamps Across a Deployment's Life

Two attributes of the `anthropic_beta_deployment` data source in the Anthropic Terraform provider (public beta) track a scheduled Claude Managed Agents deployment over time. `schedule.cron.upcoming_runs_at` looks forward, and `schedule.cron.last_run_at` looks back. A deployment here is an agent configured to run autonomously, in this case on a recurring cron schedule.

1. **Active, with no scheduled run completed.** `upcoming_runs_at` is already populated, listing up to 5 timestamps of coming cron occurrences. `last_run_at` is null.
2. **A listed time arrives.** The provider's documentation for this data source says that every fire is offset by a small per-schedule jitter. The run therefore begins at the listed time or shortly after it.
3. **The first scheduled run completes.** `last_run_at` now has a value: the time the most recent scheduled run actually started.
4. **Someone runs the deployment manually.** Nothing changes in `last_run_at`, because manual runs do not update it.
5. **The deployment is paused.** `upcoming_runs_at` stays non-empty. Its entries reflect what the schedule would do if the deployment were unpaused.
6. **The deployment is archived.** With `archived_at` set, `upcoming_runs_at` turns empty, while `last_run_at` is preserved.

Comparing the two attributes requires care about what each one measures. An entry in `upcoming_runs_at` is a cron occurrence, and `last_run_at` is an actual start time. Because of the jitter, the recorded start can fall slightly later than the timestamp that was listed for that run. An empty list of upcoming runs is the archived state rather than the paused one, since pausing leaves the list filled.